**Someone is already a member of our Anthropic Workspace and we're moving things into Terraform. I assume I import that membership with only the user ID?**

The user ID alone is not the documented format. For `anthropic_workspace_member` in the Anthropic Terraform provider (public beta), the import ID combines two values: the workspace ID first, then a slash, then the user ID. With the `terraform import` command it looks like this:

```shell
terraform import anthropic_workspace_member.example_workspace_member '<workspace_id>/<user_id>'
```

Here `anthropic_workspace_member.example_workspace_member` is the address of the resource in your configuration. Replace `<workspace_id>` and `<user_id>` with the real IDs of the Workspace and the User whose existing membership you are importing.